**Q: I went looking for something like `anthropic-agents` on pip and came up empty. What am I missing?**

Claude Managed Agents is reached from Python through the `anthropic` package itself:

```bash
pip install anthropic
```

After you build a client with `client = anthropic.Anthropic()`, the three objects that a run depends on are created under the `client.beta` namespace:

- `client.beta.environments.create` makes an environment.
- `client.beta.agents.create` makes an agent, the reusable object that holds `model`, `system` and `tools`.
- `client.beta.sessions.create` starts a session, which refers to an existing agent and an environment.

The `beta` segment is part of each call path, so include it when you type these methods.